**Running an event server without a database**

Sven runs a small MCP server for his hosting company's incident feed and redeploys it several times a week. He would rather not add a database merely to remember who wants callbacks.

The MCP Events extension (SEP-3415, created 2026-10-05, status Final) allows this if he grants short TTLs (lifetimes) on webhook subscriptions. His server can then keep all subscription state in memory: event name, arguments, callback URL, secret and derived `id`. After a restart, clients resubscribe on their next refresh cycle by calling `events/subscribe` as usual.

What happens to events during the gap depends on the event type. For types backed by a durable upstream, the client's persisted cursor (its saved position) recovers them. Emit-only event types lose them. If Sven later grants long or no-expiry TTLs, his server MUST retain those subscriptions across restarts.